Giving a member a $500.00 monthly limit when approving their spend limit increase request through the Claude API means sending 50,000 cents, written as a quoted string, when the organization bills in USD:

```json
{"amount": "50000", "period": "monthly"}
```

The value is counted in the currency's minor unit and must be a non-negative integer in string form rather than a bare number. The field that takes it is `amount`, on the beta Approve Spend Limit Increase Request endpoint.